Many small retailers send their Claude traffic through one organization run by an inventory forecasting vendor, which offers those retailers Enterprise Frontier Safeguards. The vendor's architect assumes that connecting the company's own encryption key will start records of Anthropic staff views across every retailer at once. That assumption is wrong. For an organization that offers Enterprise Frontier Safeguards to its customers, attaching a customer-managed encryption key (CMEK) doesn't turn on Access Transparency for the whole organization carrying the customers' traffic. Access Transparency, which logs human views of covered content by Anthropic personnel, turns on there one workspace at a time. The first matching case decides, and this one is checked ahead of the cases based on Claude Platform or Claude Enterprise. The architect tracks coverage workspace by workspace.